Three questions help explain a coding session that is missing from Anthropic's Compliance API. Was Claude Code authenticated with a Claude Console Developer API key? Did it run through a cloud platform? A yes to either means the usage is not included. Did it run on cloud infrastructure rather than the user's machine? That is a Claude Code cloud session, which the remote session endpoints return only if it belongs to a project in the new projects experience.